"Repair the broken tests and push your work" is the instruction that a developer of a school bus tracking app is about to send. The administrator has limited pushes to branches under `refs/heads/agent/`, and the developer assumes the agent already knows that rule.

In self-hosted Claude Managed Agents, the server doesn't volunteer it. The server names the allowed branches to the agent only after it has refused a push, so an agent with no target in its prompt may find out through a failed attempt.

The fix belongs in the prompt: state the branch. "Repair the broken tests and push your work to `agent/fix-tests`" names a destination that the `git.allowed_push_refs` entry `refs/heads/agent/` covers, because an entry that ends in `/` matches every branch under it.